**Who reviews Claude's actions on a Claude Desktop on 3P deployment**

Two reviewers can judge whether an action by Claude is risky enough to block: the organization's model provider, and the safety check built into Claude Code. The provider is asked first, and the built-in check covers any session that the provider leaves unreviewed. On a gateway with server-side Auto mode checks turned off, the session skips the request to the provider, until the built-in check ends for all organizations (from then on, versions 19.9903.1 and later ask the provider there too). This ordering governs Auto mode sessions in Claude Desktop on 3P.